On a PC that several shift workers use, a technician wants to save one employee's Claude data from Office into a short, memorable folder at the top of the drive.

That location is a poor choice. The `claude-for-msft-365-install` plugin's documentation says to treat a Claude Office add-in export folder as a secret, since it holds credentials and conversation text. The scripts set no permissions of their own, so the copy is only as private as its folder. By default, a folder created directly under `C:\` is readable by every user of that PC.

Similarly, a new folder directly in a macOS home folder is readable by every local account on that Mac, which is why the macOS example uses `umask 077`:

```bash
(umask 077; ./scripts/export-addin-data.sh --out ~/claude-export)
```

A folder that already exists keeps the permissions it has.